**How the estimator's ruling settles inferred datums and rejected models**

An inferred datum, such as one a drawing references without identifying its feature, does not stop a quote once the estimator has ruled on it at Gate 3. A model the estimator rejects has a different effect: the hours ladder still runs for that line, but with rung 3 blocked. The claude-for-manufacturing plugin's geometry estimate contract expresses both outcomes for `quote-build` through `approval.status`. A `datums[].basis` of `inferred` proceeds under `confirmed`, and the value `declined` removes rung 3.